**Worked Example: A Citation Check Under the privilege-log-review Skill**

This hypothetical example follows the citation rules of the privilege-log-review skill in the litigation-legal plugin of Anthropic's claude-for-legal repository. Suppose an attorney asks for a citation check on a motion that supports a privilege log. The counts are illustrative.

*First pass: extract.* Before checking anything, the skill has Claude read the motion and list every citation: rules, cases, statutes, local orders and record cites. The count is reported: "Found 12 citations."

*Second pass: check.* All twelve are to be checked against the cited texts. Sampling is not allowed, and neither is stopping at the first five.

*A cite that covers half a sentence.* One pinpoint cite, meaning a reference to a specific passage, is offered for the proposition "the log must describe each document and withhold only materials prepared in anticipation of litigation". That proposition has two elements. Comparing them one by one with the passage shows, in this example, that it reaches only the first. The skill calls this a "misgrounded citation": the cite exists and the passage exists, but it doesn't support the proposition as stated. Partial support of this kind is, in the skill's view, the hardest error. The fix is to split the cite or narrow the proposition, because a partly supported privilege position gets rejected once opposing counsel points out that the cite doesn't reach the contested element.

*Two texts are unavailable.* These are labeled "could not check" and never "confirmed". The skill's reason is that a false positive is worse, since it lets a bad cite through.

*Coverage report.* Filling in the skill's template gives: "Checked 10 of 12 citations. 2 could not be retrieved — verify manually. 7 confirmed. 2 flagged as potential miscitations. 1 flagged as misgrounded (cite exists but doesn't support the proposition)."